Which identifier you quote for a problem request on Claude Platform on AWS depends on who is helping. Anthropic support should get the secondary ID, found in the `request-id` response header. For an AWS support case, a CloudTrail lookup or other AWS tooling, take the primary ID, which arrives in `x-amzn-requestid`. Each response contains both headers.